**New to this: how do I let a reporting script read our Claude usage and spend through AWS?**

On Claude Platform on AWS, that data comes from the Usage and Cost Analytics API, and each of its two routes has its own IAM action in the `aws-external-anthropic` namespace:

- `ListAccountUsage` authorizes `GET /v1/organizations/analytics/usage`.
- `ListAccountCost` authorizes `GET /v1/organizations/analytics/cost`.

A script that reports both usage and cost needs both actions granted to its principal, the IAM identity it runs as.

Set `Resource: "*"` in the policy statement. Both actions are account-scoped, which means they aren't bound to an individual workspace, and naming a workspace ARN as the resource has no effect on them.